**Where advice appears in a Managed Agents session**

Code that searches a Claude Managed Agents session for `advisor_tool_result` blocks is looking in the wrong place for advice. To read it, consume the session's event stream, where it arrives as thread events. Configuration is also narrower than for the beta advisor tool on the Claude API: `caching`, `max_tokens` and `max_uses` are not available. Both differences belong to the Managed Agents advisor, set through `advisor` in the agent's `multiagent` block.